**I remember that thinking and forced tool calls can't be combined in the Claude API. Does that apply to adaptive thinking too?**

The 400 error you remember belongs to the deprecated extended thinking. With adaptive thinking, forced tool use works, meaning a `tool_choice` of `any` or `tool` is accepted. There are two conditions to keep in mind.

First, the response begins directly with the tool call and contains no thinking block, so you get the call without reasoning ahead of it. Second, some models don't support forced tool use at all, and they reject it on every request.

When reasoning before the call matters, set `tool_choice` to `auto` and use the prompt to say when the tool should be called.